**Persisting a cursor when MCP webhooks arrive out of order**

A webhook receiver for MCP events can save the cursor from any payload it gets, even when retries and concurrent requests have shuffled the arrivals. The cursor is the opaque stream position used to resume later, and arrival order does not affect whether it can be stored. The Events extension (SEP-3415, created 2026-10-05) makes this possible in webhook mode by putting a safe-watermark cursor in every payload.